`isLocalDevMcpEnabled` is a setting in an organization's Enterprise configuration. Disabling it stops members from starting a task in Claude Desktop and having the desktop app handle work in the browser through Claude in Chrome, the extension that lets Claude read, click, and navigate websites. It is the alternative to toggling the extension off entirely in Organization settings > Claude in Chrome, which is the other way to disable that desktop-to-browser option.